A Go developer at an escape room chain is writing the handler for a morning status email. If the daily puzzle-hint agent started, the email should point to its work. If it didn't, the email should give the reason.

Both answers sit on the deployment run, the record that Claude Managed Agents (beta) generates for each attempt of a scheduled deployment to start a session. A successful run contains the `session_id` of the active session it created. That field is `SessionID` in Go and C#, `sessionId` in Java and `sessionID` in PHP.

A failed run carries an `error` instead, and its `type` describes why session creation was rejected. Examples include:

- `environment_archived_error`
- `agent_archived_error`
- `session_rate_limited_error`

The handler branches on which one is present. A session ID shows that the session was created, and its later progress is followed through session events on the event stream or webhooks.